**`unauthorized_client` in Claude Platform OAuth**

`unauthorized_client` tells you that your OAuth app isn't set up for the request it made to `auth.claude.com`. In Claude Platform OAuth, a beta service, the pushed authorization request (PAR) and token endpoints return it without using up any authorization code and without revoking any refresh token. If the revocation endpoint is the one that returns it, contact Anthropic support, or your Anthropic account team if you have one.